**Q: I was under the impression that an MCP tool's name has to match the Python function's name. Is that right, and what does a full definition look like?**

They can differ. In the MCP Python SDK you pass the tool's name and description to the decorator, and each parameter gets a type hint plus a pydantic `Field` description. This example is written for version 1 of the SDK, where `mcp` is the FastMCP server and `docs` is a dictionary of document IDs to contents:

```python
@mcp.tool(
    name="read_doc_contents",
    description="Read the contents of a document and return it as a string."
)
def read_document(
    doc_id: str = Field(description="Id of the document to read")
):
    if doc_id not in docs:
        raise ValueError(f"Doc with id {doc_id} not found")

    return docs[doc_id]
```

The tool is called `read_doc_contents`, while the function is `read_document`.